**Bug triage with Claude Tag**

Claude Tag can triage a suspected bug in the Slack channel where the report arrives. It investigates the granted GitHub repository and either explains the behavior or opens a draft fix.

```text
@Claude a user reports that exports drop rows with empty dates. In acme/data-pipeline, is that a bug or intended behavior? If it's a bug, open a draft PR with a fix; if it's intended, explain here what the code does.
```

Covering both outcomes means the thread receives an answer even if the behavior proves to be intended.